**Structured outputs on Claude Fable 5.2 in CMEK organizations**

Structured outputs on Claude Platform cover two things: strict tool use, turned on with `strict: true` on a tool, and JSON outputs, requested through `output_config.format`. In an organization that uses customer-managed encryption keys (CMEK), Claude Opus 5 supports structured outputs and Claude Fable 5.2 does not, so neither strict tool use nor JSON outputs are available there for the newer model. Any Messages API request that such an organization moves to `claude-fable-5-2` should have `strict: true` and `output_config.format` removed, with the application's own code validating what comes back.